**`connector_file_uploads_enabled` and `connector_file_downloads_enabled`**

`connector_file_uploads_enabled` records a change to the organization setting that lets members send files to connectors. Its counterpart, `connector_file_downloads_enabled`, records a change to the setting that lets members get files from connectors. Both are update types in the `ClaudeOrganizationSettingsUpdated` activity that Anthropic's Compliance API returns from `GET /v1/compliance/activities`, and both carry optional, nullable booleans.

```json
{
  "type": "connector_file_uploads_enabled",
  "current_value": false,
  "previous_value": true
}
```